**Where are square brackets allowed when building a Claude request?**

*I saw `Content = [new() { Text = ... }]` in a colleague's search result code, so brackets must be fine for a user message's `Content` too. Right?*

They are two different properties that share a name. In the Claude API C# SDK, `SearchResultBlockParam.Content` is written with `[...]`, and so is `MessageCreateParams.Messages`. A `UserMessageParam` built from content blocks is the exception: a bare `Content = [...]` fails to compile with error CS9174. Write out `new List<ContentBlockParam> { ... }` and import `System.Collections.Generic`.

```csharp
Messages =
[
    new UserMessageParam
    {
        Content = new List<ContentBlockParam>
        {
            new TextBlockParam { Text = "Summarize the release plan." },
        },
    },
],
```